`data/ad_creatives/rules.golden.json` is a hand-written ruleset in the content moderation cookbook of the anthropics/claude-cookbooks GitHub repository, a cookbook that turns a written content policy into rules a program can enforce. The cookbook's evaluation uses this file for the ad_creatives domain. The other two of the three domains get their rules another way: Claude compiles them the first time the evaluation runs, and the output is cached under `evaluation/compiled/`.